Priya, a graduate student, keeps a spreadsheet with tabs for subscriptions and due dates, and it is always three weeks out of date. She mostly cares about recurring charges and what is due next.

The Personal Finance page in Claude covers this once her accounts are linked. It is a beta feature for US users on Pro, Max, and Ultra plans. The page is built from widgets that show spending, cash flow, accounts, subscriptions, upcoming bills, and short insights from Claude. She can add, edit, remove, and reorder them, so subscriptions and upcoming bills can sit at the top.

For questions, she has three routes: type on the Personal Finance page, select a suggested question, or ask in a regular chat. Typical examples are "Where did my money go last month?" and "Which subscriptions am I paying for?"